**Our Go service hands the Anthropic SDK a function that fetches its SPIFFE token. I figured the Java SDK takes the same kind of callback. Where is it?**

There isn't one. The Anthropic Java SDK doesn't accept a token provider for Workload Identity Federation, and it is the only SDK language with that exception. A Java workload has to supply its JWT-SVID, the signed SPIFFE identity token, through a file.

Run spiffe-helper, a utility that fetches the JWT-SVID from the SPIRE Agent socket, writes it to a file, and refetches it before expiry. Then point the application at that file:

```bash
ANTHROPIC_IDENTITY_TOKEN_FILE=/var/run/secrets/anthropic.com/token
```

The SDK reads the file on each token exchange when authenticating to the Claude API.